**Changing who belongs to a Zoom Phone call pickup group**

Removing members from a Zoom Phone call pickup group requires the group ID and an extension ID in the path:

```
DELETE /phone/group_call_pickup/{groupId}/members/{extensionId}
```

Seeing the current members (GET) or adding new ones (POST) needs only the group ID in the path:

```
/phone/group_call_pickup/{groupId}/members
```

The Zoom plugin's Phone API reference in anthropics/knowledge-work-plugins names the removal `removeGCPMembers`, the listing `listGCPMembers` and the addition `addGCPMembers`.